The returns lead at a shoe company is writing a checklist for new staff and needs to know which steps of a return an assistant can help with, from finding a case to closing it.

For handling returns, the AfterShip Post-Purchase plugin for Claude includes these tools: `list_returns`, `get_return`, `approve_return`, `reject_return`, `receive_return_items`, `resolve_return`, and `add_return_comment`. Two more concern return workflows: `get_return_workflow` and `list_return_workflow`. The lead can map them onto the stages the plugin supports, since Claude can move returns through approval, receiving, and resolution with the user's confirmation. According to the plugin's listing, such actions are always scoped to the user's organization and the user's own AfterShip role, which is worth noting on the checklist for staff whose roles differ.